**Q: About to write a proxy tool so my Managed Agents agent never touches our API key. Cloud environment. Anything simpler I should try first?**

Yes: check whether a vault `environment_variable` credential covers it. For Claude Managed Agents cloud environments, that is the first-class way to supply a secret to a non-MCP API or a CLI. The agent's shell sees only an opaque placeholder, and the real secret is substituted at egress, when the request leaves.

Build your host-side custom tool only if that doesn't fit. These credentials are not yet supported in self-hosted sandboxes. They also don't suit a client that rejects the placeholder through local format validation, a secret that must never leave your infrastructure, or a call that needs host-side binaries.